**Webhook events for a Python MCP server**

A server written with the official MCP Python SDK can gain `events/list`, `events/subscribe` and signed webhook delivery with no fork of the SDK, because an existing project layers those features on top. It is listed as a server implementation of the Model Context Protocol Events extension. SEP-3415, the proposal for that extension created on 2026-10-05, names the project among its implementations as `mcp-webhook-events`.